A geologist's laptop is nearly full, and a hidden folder named `.claude-science` looks like an easy thing to delete. Her access to the standalone Claude Science app has ended, and her employer doesn't yet allow adding app work to Claude, so the folder seems useless.

She should keep it, along with any other data location she chose in the app, and avoid erasing the laptop. This Claude Science folder may hold the only copy of her app work. If her organization allows it later, she can still add that work to Claude at claude.ai/move-claude-science, even though her app access is over.

One group has a deadline: organizations with HIPAA compliance enabled can't add work after March 31, 2027.